**Design note: per-model token and reasoning controls on a self-hosted Managed Agents server**

Several controls on a self-hosted Claude Managed Agents server are set per model ID, and none of those below has an environment variable. They belong in the YAML settings file, under `models.settings` or `compaction.triggers`.

*Partial overrides.* `models.settings` edits the built-in model catalog. An entry for a model that the catalog already knows needs only the fields being changed, because the rest retain their built-in values. An entry for an unknown ID adds that model.

*Output size.* The `max_tokens` field fixes the `max_tokens` of each model call, bounded by the model's output limit. Added models start at `64000`, except those whose ID is a known model's ID extended with a hyphen and more text.

*Thinking.* The `thinking` field picks the mode requested from the model, either `enabled` or `adaptive`. Its companion `thinking_budget`, a token count, accompanies `thinking: enabled`.

*Effort.* `effort_supported` records whether the model takes an effort level at all. `effort_levels` enumerates the accepted ones out of `low`, `medium`, `high`, `xhigh` and `max`, and `effort_default` names the listed level used when an agent specifies nothing. With support set to `true`, a model lacking built-in levels needs the list, and a model lacking a built-in default needs the default.

*History.* `compaction.triggers` maps a model ID to the context size, in tokens, at which a turn compacts its history. Without an entry, the trigger sits near 90% of that model's context window. Values start at `50000`, and only models that support compaction may appear.